Securing a Python client for the Model Context Protocol (MCP) involves three areas: what the server sends back, what the tools are allowed to do, and where secrets live. Server responses should be validated. Tool permissions call for caution. API keys, such as the `ANTHROPIC_API_KEY` that the Python MCP tutorial client uses to query Claude, should be stored securely in a `.env` file, which the tutorial client reads at startup with `load_dotenv()` from the `python-dotenv` package.